**Q: New admin here. How would I even know if the Claude add-in in PowerPoint didn't accept the telemetry collector address I gave it? Is there a banner or something?**

There is no banner. When the Claude for M365 add-in (Claude for Excel, PowerPoint, Word, and Outlook) refuses the address of your OpenTelemetry collector, which is the `otlp_endpoint` value, the task pane shows no message. The local sign is a single warning in the task pane's browser console that starts with:

```text
[claude] Telemetry collector not used
```

If you see it, check the address for a missing `https://`, a stray space, or an embedded user name or password. The add-in sends no traces or logs until a corrected address takes effect.